Ahmed Simmons leads a help desk team at a software company. His agents report that when they type in the code a customer gives them, Zoom Cobrowse answers with `Pincode is not found` and error `30308`. He needs something concrete to send to engineering.

According to the Cobrowse preflight runbook in the partner-built Zoom plugin (anthropics/knowledge-work-plugins), that message is a common symptom of a wrong PIN source. The PIN a customer sees should come only from the customer SDK event `pincode_updated`, and the agent has to join with that same PIN. The runbook warns against showing provisional or debug PIN values from backend records.

Ahmed's ticket can ask the engineers two things: whether the customer page displays the PIN from `pincode_updated`, and whether the agent's join uses that identical value.